**Worked example: three colleagues buy a Claude Team plan**

Suppose that three colleagues want a Claude Team plan, a business plan from Anthropic that is ordered as a number of seats. They need three seats in total.

Under the earlier rule, the minimum purchase was five seats, so this group would have had to pay for two seats more than it needed. Anthropic's claude.com changelog announced on July 16, 2026 that a new Team plan can be bought with as few as two seats, down from five. An order of three seats is above the new minimum, so the group can buy three. A pair of colleagues could likewise order exactly two.

The lower minimum holds when the Team plan is bought on claude.ai, and only in the locations where the Team plan is available. This example assumes that the colleagues are in such a location and are buying a new plan there.

Next comes the question of where to begin. One colleague already has a Pro account on her work email, so she can open claude.ai/upgrade from that account. The same route would work from a Free or Max account on a work email. Had none of the three held such an account, one of them could have signed up at claude.ai/login with a work email and chosen the Team plan.